September 30 was the deadline that Anthropic gave advisory firms for setting up a new Claude Enterprise plan in order to qualify for a usage credit, which was offered one time only. The announcement appeared alongside an invitation to learn how Claude for Financial Advisors works, on the page for Anthropic's webinar "Inside Claude for Financial Advisors."